Suppose a developer needs an MCP server that touches the user's filesystem, desktop applications or operating system, and it has to be installable on machines where neither Node nor Python is configured. Requests like that, along with talk of `.mcpb` files, of including a Node or Python runtime with the server, or of packaging, bundling, shipping or distributing a local server, are the intended triggers for one particular skill. That skill is build-mcpb, version 0.1.0, found in the mcp-server-dev plugin inside the anthropics/claude-plugins-official repository.